"Model IDs and versioning" and "Model deprecations" are two separate Claude Platform pages with separate jobs. The first, at https://platform.claude.com/docs/en/about-claude/models/model-ids-and-versions, explains how model IDs, aliases and pinned snapshots work. The second, at https://platform.claude.com/docs/en/about-claude/model-deprecations, gives lifecycle status and retirement commitments for every Claude model. One is about how models are named and versioned, and the other is about where each model stands and when it may be retired.